`cloudflare-containers/` is one of the webhook-started Claude Managed Agents self-hosted sandbox demos in Anthropic's claude-quickstarts repository. A Cloudflare Worker starts a Cloudflare Container per session, and the container runs `ant beta:worker run`. As in the `docker/` demo, the environment key, the credential for the self-hosted environment's work queue, goes into the container. The demo should therefore be used only when sessions trust each other.